**Questions and answers on "Building effective human-agent teams"**

*What is this article?*
It is a Perspectives piece that Anthropic published on June 24, 2026, associated with Claude Tag. It argues that work with AI is moving from "single-player," where one human and one agent handle individual tasks, to "multiplayer," where humans and agents pursue shared goals as a team.

*What does Anthropic mean by working in public?*
The company picks a handful of security boundaries and matches workspaces and document sharing settings to them. New channels default to public within the organization, and decisions are recorded in channels, docs and meeting notes every time. AI is given the tools and information its job needs. Anthropic acknowledges that making information internally public by default can require cultural shifts.

*Why write meeting notes with agents in mind?*
Anthropic says agents are now a primary consumer of team documentation, so artifacts and notes are written for agents to find.

*Who decides what each agent does?*
Humans chat with the agents when a project kicks off to settle the roles. Afterward, an agent might spin up other agents so that tasks reach those with the right memory and access.

*Which tools do agents get?*
They need all the tools the job requires. The article suggests BigQuery for an agent handling data analysis and the Playwright MCP for one performing QA.

*What does this look like in engineering?*
Claude agents share routine codebase maintenance: triaging feedback, planning, writing code, reviewing changes and reporting status. Each has a clear task and its own schedule, while people set goals and review output. One Anthropic engineering team started codifying roles in rosters, which made its work easier to drive and more concrete.